**Q: I've read a fair number of plugin skills. I assume the portfolio-rebalance-review skill detects BlackRock Advisor Center by trying tools named `mcp__blackrock__*` and checking whether the connector shows `connected`. Correct?**

No on both counts. This skill, part of Anthropic's Claude for Financial Advisors plugin, tells Claude to look for BlackRock Advisor Center in its tool list or through a `ToolSearch` by the system's name, and never to guess an `mcp__blackrock__*` prefix. `ListConnectors` is used only to explain a gap. The field Claude is told to read is `enabledInChat` rather than `connected`. The check works the same way as the one in Step 1 of the skill, where Claude looks for a portfolio platform.